**I thought my personal Claude preferences would be one of the sections in Organization settings. Under People, maybe? I can't find them.**

Your own settings are reached another way. From the new Organization settings layout on Team and Enterprise plans, open your profile menu and select "Settings." Doing so takes you out of Organization settings and lets you change the settings that are yours. The menu's sections, which are Organization, Spend, People, Products, and Library (named Plugins or Libraries in some organizations), group the Organization settings pages. If you only want to return to Claude, select "Back to app" at the bottom of the menu, provided you see it.